The beta template in `marketplace-considerations.md` (command-development skill, plugin-dev plugin, anthropics/claude-plugins-official) shows how a Claude Code slash command can announce a beta release. The frontmatter description carries the beta label with the example version v0.9.0, and the body warns that features may change, gives a status block and lists known limitations. The `/command` subcommands are placeholders.

```markdown
---
description: Beta command (v0.9.0)
---

# 🧪 Beta Command

**This is a beta release**

Features may change based on feedback.

BETA STATUS:
- Version: 0.9.0
- Stability: Experimental
- Support: Limited
- Feedback: Encouraged

Known limitations:
- Performance not optimized
- Some edge cases not handled
- Documentation incomplete

Help improve this command:
- Report issues: /command report-issue
- Suggest features: /command suggest
- Join beta testers: /command join-beta
```